**Q: Weird one: some Claude Code permission cards in VS Code show just Yes and No now, and pressing 2 rejected the action. Is my extension broken?**

That is intended behavior when `allowManagedPermissionRulesOnly` is set. Claude Code 2.1.331, released November 23, 2026, changed VS Code permission cards to show only Yes and No under two conditions together: that setting is on, and the card would otherwise offer an allow rule.

The keyboard shortcut changed with it. On those two-choice cards, key 2 answers No. Read the card before pressing 2 out of habit, and choose Yes when you want the action to go ahead.